Existing Claude API code for desktop control may send the beta `computer-use-2025-11-24`, declare the screen size through `display_width_px` and `display_height_px` on an entry named `"computer"`, and read `input.action` to learn what to execute. Those traits identify the older computer use tool, `computer_20251124`. Such code still runs wherever the model and platform offer that tool, though the current shape is the toolset `computer_toolset_20260801`.